**Q: Our Claude Managed Agents agent is now called "release-helper|stage=staging|ticket=OPS-212|drafts release notes". There has to be a better way?**

There is: the agent object has a separate field for each thing you've packed in there. `name` is the required, human-readable string. `description` is an optional string describing the agent. `system` is an optional string holding the system prompt. `metadata` is an optional object for arbitrary key-value pairs, which suits your stage and ticket. The `POST /v1/agents` body becomes:

```json
{
  "name": "Release helper",
  "model": "claude-opus-5-6",
  "description": "Drafts release notes",
  "system": "Write concise release notes grouped by feature.",
  "metadata": {"stage": "staging", "ticket": "OPS-212"}
}
```

Of those four fields, only `name` is mandatory; `model` is the agent's one other required field.